A vice president at an M&A advisory firm is reviewing the opening pages of a sale document that an analyst drafted. The pages wander through history and office locations, and he wants a clear standard for what belongs at the front.

Anthropic's cim-builder skill, found in the Investment Banking plugin of the anthropics/financial-services repository, defines the Executive Summary of a Confidential Information Memorandum (CIM) as 2-3 pages with four parts. The company overview says what the company does and why it wins. The investment highlights give 5-7 key selling points. The financial summary shows headline revenue, EBITDA, growth and margins. The transaction overview states what is being sold and the indicative timeline.

Measured against this structure, the analyst's draft needs those four parts up front. The history belongs in the Company Overview and the facilities in Operations, where the skill places them.